Effort is the Claude API setting that controls how thorough the model is. In token terms, it governs how much the model spends on thinking, text and tool calls. With adaptive thinking, the model decides for itself how much to think, and effort steers that decision. Lowering effort gives up some capability in exchange for fewer tokens and calls. This shortens time to last token (TTLT), the time to receive the entire response, while output tokens per second stay about where they were. A request sets it in `output_config`:

```json
"output_config": {"effort": "low"}
```